**Q: How do I see which options a Claude Code plugin still needs? And can a script fill them in?**

One command handles both jobs: `claude plugin configure <plugin>`, added in Claude Code 2.1.285 on September 29, 2026. Run it with just the plugin's name and it shows the plugin's options and which of them are unset. Add `--values-stdin` and it saves new values that it reads from standard input, which suits a script that pipes them in.

```
claude plugin configure <plugin>
claude plugin configure <plugin> --values-stdin
```

Replace `<plugin>` with the name of your plugin. A sensible order is to run the first form to find the unset options, then supply values with the second.